A marketplace startup wants a tool that reads its long returns policy and reports how it treats damaged goods. The first version, one open-ended request to the Claude API, produces commentary that nobody can trace to a line of the policy.

A two-step quote-grounding prompt suits this job. The document sits inside XML tags such as `<policy>`. Step one has Claude extract the exact quotes that matter, with a fixed reply for the case where none exist. Step two restricts the analysis to those quotes, referenced by number.

```text
<policy>
{{POLICY}}
</policy>

1. Extract exact quotes from the policy that are most relevant to damaged goods. If you can't find relevant quotes, state "No relevant quotes found."

2. Use the quotes to analyze how the policy handles damaged goods, referencing the quotes by number. Only base your analysis on the extracted quotes.
```

Working from real wording reduces hallucinations, meaning incorrect or context-inconsistent text.